**Q: Summ connector search: one exchange at a time only, correct?**

No, search isn't limited to a single exchange. The Summ connector, which links an AI assistant to an account at the crypto tax service Summ, lets you ask the assistant to search and filter transactions across every connected source, exchange and chain. The qualifying word in the Claude marketplace listing is "connected": the search covers the sources that are connected to your Summ account. If your history is spread over several exchanges and chains, a plain-language request to the assistant can search and filter across all of those connected ones.